# Easily confused pairs in Claude Managed Agents

Some features of Claude Managed Agents (beta) sound alike but answer different needs.

## Repeating on a clock, or repeating until the work is good

A *scheduled deployment* runs an agent on a recurring cron schedule. Its objects are deployments and deployment runs. A deployment can be paused or auto-paused, and deployment budgets cap what it spends.

An *outcome* drives a different loop, in which the agent iterates on its work against a rubric. You define it by sending the `user.define_outcome` event. A grader evaluates the work, and the evaluation shows up in `span.outcome_evaluation_*` events.

## A grader, or more agents

The grader judges work. Dividing work among several agents, subagents or threads is the job of the `multiagent` setting on the agent:

```
multiagent: {type: "multiagent_20261001", subagents: {...}, workflows: {type: "enabled"}}
```

The setting is paired with a system-prompt line that says when to start a run. These setups involve session threads and cross-posted tool confirmations.

## A stream, or a webhook

Streaming delivers the session's events to a client, which can handle `tool_use` as it goes. Webhooks notify you of session state changes without polling. They require an endpoint registered in the Console and HMAC verification. The payload is thin, so the receiver fetches the details afterwards.

| Need | Feature |
|---|---|
| Refresh a catalog every Monday | Scheduled deployment |
| Revise descriptions against a style rubric | Outcome |
| Split the catalog among agents | `multiagent` |
| Hear of state changes with no polling | Webhook |